An intern in the IT department has saved a copy of a controller's Claude data, ticked the task off, and queued the laptop for reimaging. The copy is still on the laptop.

One step remains. The example commands in the `claude-for-msft-365-install` plugin write a Claude Office add-in export to `~/claude-export` on macOS and `"$env:USERPROFILE\claude-export"` on Windows. Both paths are inside the user's profile on that device. If the export stays there during a rebuild, reimage or profile cleanup, it is wiped along with the original, and Anthropic cannot restore the data.

Before the reimage starts, the intern has to move the export off the device. The destination must be storage that only the people who need it can read, because the export contains sign-in credentials and conversation text.